The design references in the Canopy build plan, found in `prompts/canopy/BUILD_PLAN.md` of Anthropic's archived riv2025-long-horizon-coding-agent-demo repository, pair six influences with what each contributes to the Canopy project management app. JIRA's information density and workflows are the functional inspiration. Linear's clean, modern aesthetic is the visual one, and Notion's keyboard-first approach covers interaction. Forest and nature color palettes inspire the colors. GitHub Projects' simplicity is cited for complexity management, and Figma's collaboration feel for team features.